# Worked Example: Mapping a Vi-CELL BLU Export to ASM

Suppose a Vi-CELL BLU cell counter has exported a results file that needs converting to the Allotrope Simple Model (ASM). The field classification guide of the instrument-data-to-allotrope skill (Bio-Research plugin, `anthropics/knowledge-work-plugins` repository) gives a mapping for each column. It takes this mapping from `allotropy/parsers/beckman_vi_cell_blu/vi_cell_blu_structure.py` in the Benchling allotropy library, and it advises consulting the parser source code for the specific instrument when an authoritative mapping is needed.

**Identity columns.** Sample ID becomes `sample_identifier`, Analysis date/time becomes `measurement_time`, and Analysis by becomes `analyst`.

**Counts and densities.** Viability (%) is written as `viability`. The column Viable (x10^6) cells/mL turns into `viable_cell_density`, and Total (x10^6) cells/mL into `total_cell_density`. Cell count corresponds to `total_cell_count` and Viable cells to `viable_cell_count`.

**Size and shape.** Average diameter (μm) maps to `average_total_cell_diameter`, Average viable diameter (μm) to `average_live_cell_diameter`, and Average circularity to `average_total_cell_circularity`.

**Processing parameters.** Three columns are marked as data-processing fields: Cell type (`cell_type_processing_method`), Dilution (`cell_density_dilution_factor`) and Min/Max Diameter (`minimum/maximum_cell_diameter_setting`). A `data-processing-document` is the ASM record of the parameters behind a processed result, and the guide's example of one holds these same settings under hyphenated names:

```json
{
  "cell-type-processing-method": "trypan blue exclusion",
  "cell-density-dilution-factor": {"value": 2, "unit": "(unitless)"},
  "minimum-cell-diameter-setting": {"value": 5, "unit": "µm"},
  "maximum-cell-diameter-setting": {"value": 50, "unit": "µm"}
}
```

Here the method is trypan blue exclusion, the dilution factor of 2 carries the unit "(unitless)", and the two diameter limits, 5 and 50, are given in µm.